**Q: I've always handed a JSON schema dict to `output_format=` on `messages.count_tokens()`. In v1 of the Python SDK it throws, yet a colleague's `output_format=Order` call is fine. What's the rule?**

In v1 of the Anthropic Python SDK, `output_format=` accepts only a type on `messages.parse()`, `messages.stream()`, `messages.count_tokens()`, `beta.messages.parse()`, `beta.messages.stream()` and `beta.messages.tool_runner()`. Your colleague passes a class, which is valid. In 0.x, `messages.stream()`, `messages.count_tokens()` and `beta.messages.stream()` also took a raw schema dict and forwarded it as `output_config.format`. That form now raises a `TypeError`, so send dicts through `output_config` yourself:

```python
# schema dict
client.messages.count_tokens(..., output_config={"format": {"type": "json_schema", "schema": {...}}})

# class, unchanged from 0.x
client.messages.count_tokens(..., output_format=Order)
```